Agent Skills, the modular capability packages that give agents specialized knowledge and workflows, have a composable architecture. Anthropic's guide "Building effective AI agents" explains that they can work together on complex tasks and invoke other skills as needed. In its example, a compliance skill might call a document analysis skill, which in turn uses a specialized extraction skill. Composition of this kind lets teams build hierarchies of capability without creating monolithic implementations.